**I keep a bunch of reference files in a Claude project. When Claude runs code to build a spreadsheet for me, can it get at those files?**

Yes. Files in your Claude projects are accessible through Claude's computing environment, the sandbox that the code execution and file creation feature uses to write and run code. They also remain in context, so Claude can refer to them in the conversation and use them in file creation workflows, such as building an Excel spreadsheet or a Word report. One caution comes with that access: project content is among the information Claude could be tricked into leaking through hidden malicious instructions, so monitor Claude while it works.